# Worked Example: From Five Cities to a Week in Kyoto

This Claude Academy example follows a traveler through one conversation in the Claude app.

**The opening request.** The traveler names five candidates (Lisbon, Reykjavik, Dubrovnik, Kyoto and Oaxaca), says the vacation is in June with a departure from San Francisco, and asks for a side-by-side comparison spreadsheet with color-coding, links to official tourism sites and a small photo of each place. Telling Claude the destinations, the timing and what matters most is what makes such a request useful, along with naming dimensions of interest such as costs, food, activities or ideal trip length.

**The file.** Claude gives each city its own column, topped by a thumbnail image. Down the rows run travel logistics, experience ratings, "Best For" ratings (family-friendliness and couples appeal), a budget analysis with an automatically calculated 7-day total, key highlights and official links.

**The refinement.** The first ratings treat every factor as equally important, so the traveler follows up: "The current ratings weigh all factors equally, but I care most about culture and food. Can you add a 'weighted score' column that emphasizes those dimensions? Also add a 'language barrier' rating since I don't speak these languages." Claude can reweight the analysis, add dimensions and adjust criteria in response to prompts like this one.

**The itinerary.** After settling on Kyoto, the traveler stays in the conversation and asks for a 7-day plan with temples to visit, neighborhoods to explore, restaurants for each meal and day-trip options, plus approximate costs and booking information. Claude can research and build this day-by-day itinerary once a destination is chosen.